The first-party Claude API and the cloud platforms are the two routes to Claude. The cloud route runs through AWS, Google Cloud or Microsoft Azure. Four considerations guide the choice between them: infrastructure, feature availability, compliance requirements and pricing preferences. Authentication follows the route taken, so code that reaches Claude on a cloud platform uses the credentials of that platform.